`The usage fix wasn’t fully sent. Open usage and try again.` is a message the Claude Code VS Code extension can show. When it appears after Remote Control connected, the fix has two steps in order: disconnect Remote Control, then try again. That fix is tied to this condition, namely that the message came up after the Remote Control connection was made.